**`tool_response` for the `REPL` tool**

`tool_response` holds the output of Code Mode code when a Claude Code `PostToolUse` hook matches `REPL`, the tool that runs the JavaScript Claude writes in this experimental feature. Its fields include `code` (the JavaScript), `result`, `stdout`, `stderr`, and `toolsUsed`. This example comes from code that read `notes.txt` through Bash:

```json
{
  "code": "(await $`cat notes.txt`.text())",
  "result": "deploy token: abc123",
  "stdout": "",
  "stderr": "",
  "toolsUsed": ["Bash"]
}
```